**I tried to give Claude Code's `httpProxyPort` the URL of our proxy server, which lives on a different host. What format does it want?**

It doesn't take a URL or a hostname. In Claude Code, `sandbox.network.httpProxyPort` is a number identifying a local TCP port, where your own HTTP proxy receives traffic from sandboxed commands:

```json
{
  "sandbox": {
    "network": {
      "httpProxyPort": 8080
    }
  }
}
```

Since your proxy runs on another machine, this is the wrong setting for you. Set the `HTTPS_PROXY` environment variable instead. The `httpProxyPort` key is unset by default, and while it stays unset Claude Code starts a proxy of its own to handle the sandbox's HTTP traffic.